Your own authorization service is one of two explanations when a scheduled deployment in self-hosted Claude Managed Agents starts no sessions and its runs show no error. Schedules don't run on a server that uses such a service. The other explanation is server availability: if your servers were busy or down, the result is late and skipped runs. Check both causes once you have confirmed that the runs contain no error.